A pull request lands on a wedding seating planner's repository with a one-word change. The author explains that a Claude API call from the agent's code was being refused, that the error ended by suggesting a sandbox with full network access, and that flipping the network setting from `limited` to `unrestricted` follows that hint.

The reviewer should reject it. The planner runs in a cloud sandbox on Claude Managed Agents, which is in beta under the header `managed-agents-2026-04-01`. Switching to `unrestricted` networking is the wrong remedy for Claude API sandbox-restriction errors, even when the message closes by suggesting full or unrestricted network access. Under `unrestricted` networking, anything in the sandbox can leave it.

The correct change keeps the environment `limited` and moves the refused Claude API calls out of the sandbox. Adding hostnames to `allowed_hosts` is no alternative either, since these errors come from the Claude API.